A build engineer maintains a repository where several config files are symlinks into a shared directory. After rolling back an agent's edits through the TypeScript Agent SDK, he wonders whether every tracked path was handled, and he has been comparing directory listings by hand to find out.

The `rewindFiles()` operation reports this itself. Its result type, `RewindFilesResult`, has an optional number called `skippedLinks`, which counts the tracked paths that the rewind skipped for link safety, such as symlinks.

```typescript
function warnAboutLinks(result: RewindFilesResult) {
  if (result.skippedLinks) {
    console.warn(`${result.skippedLinks} tracked paths were skipped for link safety`);
  }
}
```

The field requires Claude Code v2.1.216 or later. Because the SDK version tracks the Claude Code version it bundles, that means an SDK release with patch number 216 or higher. The value is a count, so it tells him how many paths were skipped.